In late December 2024, an engineering manager at a logistics company is deciding where to run a document assistant. One team calls Claude directly through Anthropic, another works on Amazon's cloud, and a third on Google's. She asks whether the feature that reuses long context between requests is ready on all three.

That feature is prompt caching, and Anthropic answered her question in an update dated December 17, 2024, added to its article "Prompt caching with Claude." As of that update, prompt caching was Generally Available on the Anthropic API. In Amazon Bedrock and on Google Cloud's Vertex AI it was available in preview. So the team using the Anthropic API had a generally available feature, while the teams on Bedrock and Vertex AI could use it at the preview stage.